**What's in the Telegram Posts Skills plugin from Automations.app?**

Telegram Posts Skills - Automations.app is a plugin on the Claude marketplace that bundles 12 Agent Skills for writing Telegram posts. Between them, the skills cover channel and group briefs, announcements, message formatting, media posts, link digests, discussion prompts, polls, pinned guides, offers, moderation notices, corrections, and approval-ready handoffs. Some of the individual skills named in its listing are telegram-channel-announcement, telegram-channel-group-post-brief, telegram-correction-status-update, telegram-editorial-link-digest, telegram-group-discussion-prompt and telegram-media-post-brief. The marketplace listing calls the set "12 practical Telegram Posts Agent Skills" and offers an "Add to Claude" button.